**Which calls does a Zoom co-browsing integration use?**

Developers writing a collaborative-browsing integration for Zoom have one method on the SDK object and five on the session object to look up. The first is `ZoomCobrowseSDK.init()`. The session methods are `session.start()`, `session.join()`, `session.end()`, `session.on()` and `session.getSessionInfo()`. These six are the Zoom Cobrowse SDK methods named for the API reference in the `zoom-cobrowse-sdk` skill, which ships in the partner-built Zoom plugin of the anthropics/knowledge-work-plugins GitHub repository.